# How to prepare Auto mode for February 16, 2027

This procedure is for administrators of Claude Desktop on 3P who use the Claude API as the model provider (`inferenceProvider` set to `anthropic`). Auto mode depends on a safety review of Claude's actions. Claude Code's built-in safety check, which reviews actions when the provider doesn't, ends on February 16, 2027, at 10 AM Pacific Time (18:00 UTC). Finish both tasks below before then.

## Task 1: Confirm that the provider reviews actions

1. List every model that your users can select. Each model needs its own test.
2. Open the procedure named "Test Auto mode checks on one device" and begin at the step **Start a Code session in Auto mode**.
3. Skip any instruction about the **Server-side Auto mode checks** setting. With the Claude API as provider, that setting has no effect.
4. Read the diagnostic report. The model passes when the report shows a `verdict` line and shows no `no_verdict` line. Both conditions must hold.
5. If the procedure's results table tells you to check a gateway, check the proxy that you set with a base URL key, if you use one.
6. Repeat steps 2 through 5 for the next model on your list.

## Task 2: Update Claude Desktop on every device

The required version is 19.9903.1 or later. On earlier versions, turns in Auto mode can fail after the built-in check ends, and a passing result in Task 1 doesn't replace the update.

Order matters if you install Claude Code on SSH hosts yourself. In that case, update those hosts first, and then update Claude Desktop on the devices.